**Customizing a plugin skill in Claude Cowork**

A plugin skill, such as `/recruiting-pipeline` from the Human Resources plugin, is a starting point in Claude Cowork. You can customize it with your own practices and expertise, or save the work you've just done as a skill of your own. One prompt covers either route:

```
Make what we've done in this task so far into a skill, or edit the /recruiting-pipeline skill with my feedback.
```

After a few minutes of conversation, the skill runs with your standards from then on.